Someone who reads a Gmail, Yahoo, or iCloud address in Outlook, or who connects an IMAP or POP account there, cannot use Claude for Outlook with that account. Running a supported Outlook client is not sufficient, because the requirement also covers where the mailbox is hosted. For the add-in to work, the mailbox has to be on Exchange Online, through Microsoft 365.